To find PagerDuty incidents, a caller can narrow by status (`statuses[]`: `triggered`/`acknowledged`/`resolved`), urgency (`urgencies[]`: `high`/`low`), service (`service_ids[]`), team (`team_ids[]`), currently assigned user (`user_ids[]`), `incident_key`, an ISO-8601 `since`/`until` window, or `date_range=all`. Results are ordered with `sort_by` on `created_at`, `resolved_at` or `urgency` plus `:asc` or `:desc`, and the request also takes `include[]`, `limit` and `offset`. The pagerduty-api skill in Anthropic's claude-tag-plugins repository gives `GET /incidents` for the list and, when only a number is needed, `GET /incidents/count` with the same filters.

```
GET /incidents/count?urgencies[]=high
```